# Claude Code 2.1.219: Which Change Matches Which Need

Claude Code 2.1.219 was released on July 24, 2026. The table pairs common needs with what that version offered.

| Need | What 2.1.219 provided |
|---|---|
| The default Opus model | Claude Opus 5 (`claude-opus-5`) |
| Fast mode | `/fast` on Opus 5 or Opus 4.8 |
| Silent denial of unlisted hosts in the sandbox | `sandbox.network.strictAllowlist` |
| An action after a directory is added | The `DirectoryAdded` hook |

**Choosing a model.** Claude Opus 5 was new in this release and took over as the default Opus model. It came with 1M context, and its fast mode was priced at $10/$50 per Mtok (million tokens).

**Staying in fast mode.** Opus 4.7 was removed from fast mode, which left Opus 5 and Opus 4.8 as the models that `/fast` applied to. Someone on Opus 4.7 who wanted fast mode needed to move to one of those two.

**Moving API code forward.** The claude-api skill was updated to default to Claude Opus 5, and it gained a migration path for code coming from Opus 4.8.

**Locking down sandbox networking.** The `sandbox.network.strictAllowlist` setting fit cases where a sandboxed command should be refused outright when it reached for a host outside the allowlist. It denied such hosts with no prompt.

**Responding to a growing workspace.** The `DirectoryAdded` hook fired once `/add-dir`, or the SDK control request `register_repo_root`, had registered another working directory in the middle of a session.